**Q: Half our staff never get around to connecting their accounts. Can Claude Enterprise hand out connector access through our identity provider instead?**

Yes, with Enterprise-managed authorization (EMA). Normally each member connects their own account to a connector, a step called the member gate. With EMA you provision access centrally through your organization's identity provider (IdP). Once a connector is enabled, everyone in scope receives it automatically at their first login, and their permissions are inherited from the IdP groups and roles they already have.

There is one limit: EMA is available only for connectors whose provider has built support for it. Expect some connectors on your list to keep requiring members to connect their own accounts.